A TypeScript developer named Jonas is adding a company lookup to a sales tool. He wants an agent to research a company and hand back fixed fields, and he needs the exact call.

Structured outputs in the TypeScript Claude Agent SDK cover this. Jonas imports `query` from `@anthropic-ai/claude-agent-sdk`, puts an `outputFormat` object in `options` with `type: "json_schema"` and his JSON Schema, and iterates over the messages with `for await`:

```typescript
import { query } from "@anthropic-ai/claude-agent-sdk";

const schema = {
  type: "object",
  properties: { company_name: { type: "string" } },
  required: ["company_name"]
};

try {
  for await (const message of query({
    prompt: "Research Anthropic and provide key company information",
    options: { outputFormat: { type: "json_schema", schema: schema } }
  })) {
    if (message.type === "result" && message.subtype === "success" && !message.is_error && message.structured_output) {
      console.log(message.structured_output);
    }
  }
} catch (error) {
  console.error(`Session ended with an error: ${error}`);
}
```

The `try`/`catch` is there because a single-shot `query()` throws after yielding an error result.